Praise for the TRES Finance plugin for Claude Code is also followed up with questions: the specific thing that worked, any good surprise, the workflow or use case where it stood out, and possible changes that would improve it further. General comments get three questions of their own, covering which part of the experience prompted the reaction, what was unclear or confusing, and what would have improved it. Claude takes both sets of prompts, one for positive feedback and one for general feedback, from the plugin's `tres-request-skill-update` skill.